Theatre technicians use Claude to write lighting cues into a console through a tool. The developer throws a plain `Error` when a cue list looks cut short, but the retry handler treats it like a network glitch and sends the turn again.

A streaming loop over the TypeScript SDK's beta tool runner needs a way to tell deliberate stops from stream failures worth retrying. A small dedicated error class does this. It is thrown when a tool input was cut off and when the stop reason is `schema_enforcement_failed`, and the `catch` block passes it straight up.

```typescript
class TruncatedToolInput extends Error {}

// after finalMessage(), for a cut-off tool call:
throw new TruncatedToolInput(`tool input cut off by ${message.stop_reason}`);
// for schema_enforcement_failed:
throw new TruncatedToolInput("output never matched the schema");

// in catch (err), where attempt counts consecutive failures:
if (err instanceof Anthropic.APIError || err instanceof TruncatedToolInput || attempt >= 2) {
  throw err;
}
```

Unparseable JSON and dropped connections still fall through to a retry.